Billing through a removed test user's connections doesn't necessarily halt at once. For a Linked billing app in the Claude Platform OAuth beta, new requests that bill the organizations that person connected typically stop within about 10 seconds. Your error handling can meet two outcomes. A request carrying the access token of an ended connection can receive a `401 authentication_error`, while the usual refusal is `user_profile_billing_not_authorized`.